**Use your Claude API account** is a screen in Claude Desktop 3.1623.1 or later. On a device that has no Claude Desktop configuration, the standard sign-in screen links to it. From there a user can click **Sign in with Claude Console** or enter an API key, and an administrator doesn't have to set anything up. Devices whose configuration is managed by an MDM profile, registry policy, or the root-owned configuration file on Linux don't offer this sign-in.